A pull request for a restaurant inventory assistant shows the word `model` twice in one request body, and the reviewer flags it as a duplicate. The author intended a quick model to write the purchase orders and a smarter one to guide it.

Both fields belong there. The request uses the Claude API's advisor tool (beta), which involves two models, and position tells them apart. The top-level `model` on the request is the executor, the faster, lower-cost model that generates most of the tokens. The `model` field inside the advisor tool definition is the advisor, the higher-intelligence model consulted for planning.

```json
{
  "model": "claude-sonnet-4-6",
  "tools": [
    {"type": "advisor_20260301", "name": "advisor", "model": "claude-opus-4-8"}
  ]
}
```

Here Claude Sonnet 4.6 executes and Claude Opus 4.8 advises. Swapping the two values returns `400 invalid_request_error`, because the advisor must be at least as capable as the executor.